"What do we do first?" asks the lead of a museum audio-guide team whose Azure services will call Claude using their Azure identities. The team runs on two different Azure platforms and fears two unrelated projects.

Workload Identity Federation (WIF) with Microsoft Entra ID has the same four steps on every Azure platform:

1. Create one app registration in the Entra tenant to represent the Claude API audience, the target that workloads request tokens for.
2. Set up the platform identity: a managed identity on VMs, VM Scale Sets, App Service, Functions and Container Apps, or Entra Workload Identity on Azure Kubernetes Service (AKS).
3. Configure Anthropic by registering the tenant's Entra issuer, creating a service account and writing a federation rule that matches the token's claims.
4. At runtime, exchange the Entra token at `POST /v1/oauth/token` for an `sk-ant-oat01-...` access token and call Claude with it.